**Q: My company says we use Claude Code "through an LLM gateway." What is that, and does my own claude.ai account still get used?**

An LLM gateway is a proxy that your organization operates, and it sits between Claude Code and the model provider. Which identity Claude Code uses depends on whether a gateway credential from your organization is active. As long as one is, Claude Code authenticates with that credential and sets your personal claude.ai login aside. To see which one is in play, run `/status` in a Claude Code session and read the **Status** tab: a line naming `ANTHROPIC_AUTH_TOKEN`, `ANTHROPIC_API_KEY`, or an `apiKeyHelper` means the gateway credential is active.